Deciding which edit to fix first takes two sorting passes when an application invalidates earlier Claude reasoning by rewriting content it already sent to the Claude API. The first pass groups causes by how serious their kind of edit is, and the second orders each group by the amount of reasoning lost. A badly affected conversation gets no rating of its own, because the rating attaches to whatever caused the edit. That rating is the severity tier, used when migrating to models with preserved thinking, such as Claude Fable 5.1, whose `thinking` blocks must match the conversation that produced them.